**Design note: app access in Claude Code CLI computer use**

Computer use lets Claude see and operate apps on a Mac from an interactive Claude Code session on macOS 14 or later. It is available on Pro, Max, and Ultra plans, and in public beta on Team and Enterprise, where it needs v2.1.336 or later and an Owner's activation. Access to apps is granted in layers.

**Approval is per app and per session.** Enabling the `computer-use` MCP server does not open every app on the machine to Claude. When Claude first needs a particular app in a session, the terminal shows a prompt with two choices, **Allow for this session** and **Deny**. The prompt lists the apps Claude wants to control and any extra permissions, such as clipboard access. If Claude will take full control of the screen, it also states how many other apps will be hidden.

**Apps with broad reach are labeled.** The prompt adds a warning so the user knows what approval grants:

| App | Warning shown |
| :- | :- |
| Terminal, iTerm, VS Code, Warp, other terminals and IDEs | Can run commands on your computer |
| Finder | Can open, change, or delete any file, and run apps and scripts |
| System Settings | Can change system settings |

Finder matters beyond its own windows: Claude needs Finder approved to click the desktop or the Dock as well.

**Category sets the level of control.** Approval does not always mean full access. Browsers and trading platforms are view only. Terminals and IDEs are click only. Most other apps get full access.